**`predefined_agents` lists after a mid-session domain update**

Agents in the `predefined_agents` list of `subagents` keep their own domain lists when a Claude Managed Agents (beta) multiagent session has its tools updated. Their `allowed_domains` and `blocked_domains` for `web_search` and `web_fetch` remain as each agent's definition set them at session creation. The update still reaches all threads: each one applies the session's new lists starting with its next turn.